**Spotting an overbuilt solution**

Did the agent create a new module, a wrapper class and a configuration option in response to a one-line request? Surplus files, abstractions without a need, and unrequested flexibility are the markers to watch for with Claude Opus 4.5 and Claude Opus 4.6. Specific prompt guidance is the remedy: restrict edits to those directly requested or clearly necessary, then set rules for scope, documentation, defensive coding, and abstractions. The tendency is called overengineering, or overeagerness, and Anthropic offers a sample prompt to minimize it.